**Where to record an S3 path or commit SHA for a session**

A spawn script that launches a self-hosted sandbox needs some way to learn which object to download or which commit to check out for a given session. Claude Managed Agents, in beta, handles this through a field on the session: write the S3 path, commit SHA or similar pointer there, and read it back at launch. That field is `metadata`, capitalized as `Metadata` when you work in the C# or Go SDK.